**Where to manage personal and shared cloud environments**

Two kinds of Claude Code cloud environment show up together at claude.ai/code: personal ones, which belong to the account that made them, and shared ones, which an Owner created. To see them, or to add, edit, or archive an environment, finish web onboarding and go to the screen for starting a new session. Below the message box is a row of controls, and the first of them is the environment selector.